**Is there an official Rust library for calling Claude, or do I have to write my own HTTP client?**

An official library exists. Anthropic announced on December 16, 2026 that the Rust SDK for the Claude API was available in public beta. An SDK, or software development kit, is a library for working with a service from a given programming language, and this one lets developers build with Claude in Rust. Its requests and responses are typed, so a Rust program works with defined types for what it sends to Claude and what it gets back. The December 16, 2026 changelog entry carried the Beta label and was listed for API accounts.